**Q: Is it true that the Claude API won't delete a SCIM-provisioned RBAC group as long as our directory is still connected?**

Yes, that is correct. The beta Delete RBAC Group endpoint in the Claude API deletes an RBAC (role-based access control) Group identified by its ID:

```
DELETE /v1/organizations/rbac_groups/{rbac_group_id}
```

An exception applies to groups that an identity provider provisioned, which have the source type `"scim"`. Those groups cannot be deleted via the API while a directory is connected. The restriction on deletion is tied to that condition, whereas the rule that `"scim"` groups cannot be modified via the API is stated without it.